An entry for the wait tool (`wait_20261101`) is mandatory in `tools` whenever a Claude Messages API request's `messages` contain a running result or a late result. A running result is a `tool_result` block with `status: "running"`, and a late result is a further `tool_result` block sent afterward for the same call. The requirement depends on what the conversation history holds, so it still applies after every async call has ended.